A platform engineer named Tomas maintains a service split across several repositories. One pull request touches code that also calls a shared internal library and an open-source package, and he wonders how far the agent helping with that pull request can look.

For PR Steward, the agent that works on open GitHub pull requests, the reach of a session in an Anthropic-hosted environment has three parts. The session begins with the repository that the pull request belongs to, and it both reads and writes that repository. It can fetch public repositories on github.com, which covers the open-source package if it is hosted there. GitHub search on github.com can also bring back results from other github.com repositories that the organization has added for PR Steward. If Tomas's organization has added the shared library's github.com repository for PR Steward, matches from it can show up in the session's searches.